# Decision guide: does the Yardi Virtuoso plugin match a team's work?

A team that is considering the Yardi Virtuoso plugin for Claude can compare its own work with what the plugin's Claude marketplace listing states. Four checks cover it.

**1. Role.** The intended users are investment, property and asset management professionals. A team in one of those three fields falls within the stated audience.

**2. Subject of the questions.** The plugin lets those professionals query portfolio data, market analysis, financial models and predictive maintenance insights, and the queries are phrased in natural language. A team whose questions concern these four subjects matches the described use.

**3. Way of working.** According to the listing, analysis can be performed without manual data extraction. The same description covers exploring strategic scenarios and asking complex operational questions. The listing claims that all of it is grounded in accurate, enterprise-grade Yardi data, which makes the plugin relevant where Yardi data is what the team wants to examine.

**4. Named tools.** Five tools appear on the listing:

- `rfm_connectai_create_work_order`
- `rfm_connectai_search_work_orders`
- `rfm_workorder_mark_work_order_as_complete`
- `vn_mcpframework_get_autocomplete`
- `vn_mcpframework_list_autocomplete_types`

A team that handles work orders will find three tool names that mention them, with wording that refers to creating, searching and marking as complete. The other two names refer to autocomplete.